**The `_upgraded` database left behind by a restore**

The database whose name ends in `_upgraded` keeps what clients wrote after the backup, once a self-hosted Claude Managed Agents restore is done. Drop it when you no longer need that data. Before restarting your applications, confirm that a new session with an agent that isn't paused can run a command. If you use the Files API, list the files whose contents are gone with:

```
cma-server files audit
```